**`request` and `response` inside `details.content`**

The `request` and `response` keys under `details.content` show what Anthropic stored for a message flagged in a Safety Case, as returned by the beta Safety Cases API. `response` is `null` when none was stored. Anthropic alters the stored content in four ways, so it differs from the original:

- Some URLs are cut to their host.
- MCP server tokens are redacted.
- Thinking blocks are removed.
- An image or a document can be replaced with resized images or a placeholder.